# Symptom lookup: Claude Desktop behind a restrictive firewall (Claude for Government)

Use these entries when Claude Desktop on Claude for Government misbehaves after firewall changes. Successful sign-in doesn't rule out a block on `*.claude.ai` or `*.anthropic.com`, because sign-in, configuration, and model inference use no hosts under those domains.

**Chat conversations, Cowork tasks, or Code sessions won't start.** Check whether `downloads.claude.ai` is reachable, since a rule for `*.claude.ai` blocks it. Devices installed with the standard installer get required components from that host and can't start sessions without them. The offline installer variant includes the components and avoids the problem.

**Everything worked until the app was updated.** Updates often change those components. The sandbox virtual machine, used for Cowork shell commands and for Advanced file analysis in Chat, can't start again until the app downloads the new versions from `downloads.claude.ai`.

**The app no longer updates itself.** Automatic updates come from hosts under the two domains. An agency that blocks the domains has to distribute updates on its own.

**Web fetch fails in Code sessions.** Look at the app version. On versions earlier than 1.37937.0, the tool sends the page's hostname to `api.anthropic.com` first and fails if that host is blocked.

**Icons, previews, and widgets are missing.** Traffic to the app's non-essential service hosts is being blocked. The app keeps running without those elements.

**Logs show no telemetry going to Anthropic.** This is normal. Claude for Government does not contact Anthropic-bound telemetry endpoints.